**Is it safe to cache `claude_proj_file_...` IDs as permanent keys in my database?**

It is not. These IDs identify files in the new projects experience, and every save gives the file a new ID. An ID stored before the latest save usually makes the Compliance API return 404 `not_found_error` with this message, even though the file still exists:

```text
No file is found with the provided id.
```

When you get that body, find the file's current ID by listing the project's attachments:

```text
GET /v1/compliance/apps/projects/{project_id}/attachments
```

The same message can also mean that the file was deleted or that the ID is not in an organization your key can read, so do the lookup before you mark the file as gone.